**Q: When I remount a disk I always unmount the old one first. Same idea for switching buckets in Enterprise Frontier Safeguards?**

That habit works against you here. In Enterprise Frontier Safeguards (EFS), a beta feature of Claude Platform, a workspace should go straight from the old Amazon S3 bucket to the new one. If you take the old bucket off before selecting its replacement, new Sealed Safety Data can go to Anthropic-managed storage rather than to storage you own. So leave the old bucket selected while you create and connect the new one. Then, in the Claude Console, pick the new bucket under **Sealed Safety Data storage**, pick it under **Safety Case and Transcript storage** too if the old bucket is set there, and save.